Each morning a sailing club's app turns marine forecasts into a short bulletin, and its developer keeps a logbook of exactly which software produced each one. She wants the model entry in that log to name one fixed version rather than a nickname.

For Claude Haiku 4.5 on the Claude API, the fixed version is the pinned snapshot `claude-haiku-4-5-20251001`. That dated string is the model ID to pass in requests and to write in the logbook. The shorter `claude-haiku-4-5` is a convenience alias, a second name that resolves to the same snapshot, so both strings reach one model and only the dated one spells out the version.

Both forms apply to the Claude API; several cloud platforms format the ID differently. Claude Haiku 4.5 is a legacy model, and Claude Haiku 5.5 is the current Haiku model.